Two surprises can appear together in logs after a multi-turn assistant moves from Claude Haiku 4.5 to Claude Haiku 5.5: the recorded reasoning is blank, yet earlier reasoning is adding to input tokens. The blank text is the Claude Haiku 5.5 default, in which each block holds a `signature` and an empty `thinking` field. The added input arises because Claude Haiku 5.5 retains earlier turns' thinking in context, whereas Claude Haiku 4.5 retains just the most recent turn's. The Messages API objects involved are thinking blocks, and thinking block clearing removes the older ones.